When an organization's Claude Code cloud sessions export OpenTelemetry data but its Claude Tag sessions send nothing, check where the telemetry variables were set. Values that Claude Code fetches at startup, in every place those organization settings apply, come from the `env` block of server-managed settings, and that block leaves Claude Tag sessions unconfigured. Claude Tag telemetry in Anthropic-hosted environments needs the variables set on the cloud environment instead.